**My understanding is that server tools run until the job is done, all within one API call. Right?**

Only up to a limit. While running server tools such as web search, the Claude Messages API uses a server-side sampling loop, and that loop defaults to 10 iterations for each request. A task that reaches the limit returns with `stop_reason: "pause_turn"` and an unfinished turn.

Every agent loop that uses server tools should handle that value. To continue, send a new request with the earlier messages, the paused `content` unchanged as an `assistant` message, the same `tools`, and no user message afterward, plus the container ID if the response included a `container`. Requests that enable the Resumable Messages beta continue with the resumption token instead.